**When Claude Science code needs more files or sites than it can reach**

Code that could delete your files or send your passwords and data to anyone is the risk you accept by removing the limits on a connected machine, and the risk grows in **Auto** mode, where Claude may run code with no prompt to you. Those limits come from the sandbox that Claude Science applies to machines connected through the **Add compute** command. Turning it off is allowed unless your Team or Enterprise Owner blocks it; if the command says your admin doesn't allow it, keep the sandbox on or ask an Owner.